Finding a video, building a new playlist, or updating a folder, label or custom field in a Brightcove account can be done from Claude. So can starting an ingest and monitoring it, or managing captions, audio tracks and metadata. These tasks are handled by the Brightcove MCP server, the connection between Claude and Brightcove that appears in the Claude marketplace as the Brightcove plugin.